**Routing, credential and `CLAUDE_CONFIG_DIR` variables in the cached Claude Code `env` block**

`ANTHROPIC_BASE_URL`, provider selectors such as `CLAUDE_CODE_USE_BEDROCK` and `CLAUDE_CODE_USE_VERTEX`, and provider endpoint URLs such as `ANTHROPIC_BEDROCK_BASE_URL` control API routing and provider selection. `ANTHROPIC_API_KEY`, `ANTHROPIC_AUTH_TOKEN` and `CLAUDE_CODE_OAUTH_TOKEN` are authentication credentials, and `CLAUDE_CONFIG_DIR` selects the configuration directory. If server-managed settings (available on Claude for Teams and Claude for Enterprise) set any of these in `env`, Claude Code withholds the cached values until the server confirms the payload for the session. Values from endpoint-managed settings are unaffected.